**Product wants a message after every tool call. If I stack all the prompting tricks, will Claude Fable 5.2 deliver that?**

Don't promise it. You get more interactive updates by combining two techniques: a harness reminder appended after several silent tool-calling steps (where mid-conversation system messages are supported), and system prompt text that asks for an opening line, brief updates, and a standalone closing recap. Even with both in place, expect Claude Fable 5.2 to run several tool calls between updates. The model works well on long-running asynchronous tasks, and for that reason Anthropic recommends it for work where nobody needs frequent updates.